A developer at a media company is designing a database table that catalogs attachments from archived claude.ai chats. She makes a creation time column mandatory, and inserts fail for spreadsheets that Claude produced.

Her data comes from Get chat messages, a Compliance API endpoint for Claude Enterprise organizations. In its example response, the two file arrays on a message have slightly different fields. An entry in `files`, which lists user attachments, looks like this:

```json
{
  "id": "claude_file_01UaT9wBcDfGhJkLmNpQrSv7",
  "filename": "dashboard_mockup_v1.pdf",
  "mime_type": "application/pdf",
  "size_bytes": 482133,
  "md5": "56367e4d2705cc9c025ad07424e944f0",
  "created_at": "2026-04-10T08:09:10Z"
}
```

Entries in `generated_files`, which lists files the assistant created through tool use, show `id`, `filename`, `mime_type`, `size_bytes` and `md5`, with no `created_at`. The five shared fields suit common columns, and the creation time column should be optional. The enclosing message has a `created_at` of its own.